The 1-minute elevator pitch in Skill 8 (Integration and Synthesis) of the Bio-Research plugin's scientific-problem-selection skill is a four-line template with bracketed slots for the researcher to fill:

- "I'm working on [problem] because [why it matters]"
- "Current approaches are limited by [gap]"
- "My angle is [approach] which is novel because [what's new]"
- "This will [impact] and I have [advantage]"

The skill says to practice the pitch until it is natural, passionate and memorable.